**Q: My skill's `description` says it's only for public endpoints, and the details live in a linked checklist file. Code Review loads the whole skill folder, doesn't it?**

No. When the root `REVIEW.md` includes a skill with a line like `@.claude/skills/api-review/SKILL.md` (which works only from a protected branch), Claude Code's Code Review receives just the body of `SKILL.md`.

The frontmatter doesn't reach the review, so restate the public-endpoints condition from `description` in the body. Scripts, linked files, and `@file` references aren't loaded either, so copy what the review needs from the checklist into `SKILL.md`. A link or `@file` reference to a repository file appears to the review as a plain-text path or a placeholder, so say in words what it points to. Editing those links also changes how the skill works in Claude Code.